# Code Review: A Shell Script That Inspects a Managed Agent

A teammate submitted this Bash script, which calls the Claude API's beta Get Agent endpoint for Managed Agents and reads the JSON with `jq`:

```bash
curl "https://api.anthropic.com/v1/agents/My First Agent?version=0" \
    -H "Authorization: Bearer $ANTHROPIC_API_KEY" > agent.json
jq -r '.model' agent.json
jq '.skills[] | select(.version == 2)' agent.json
```

**Comment 1: the path holds a name.** The endpoint's only path parameter is `agent_id`, a string that uniquely identifies the agent. It looks like `agent_011CZkYpogX7uDKUyvBTophP`; "My First Agent" is the value of the `name` field.

**Comment 2: `version=0` is out of range.** The optional `version` query parameter is an int32 number that must be 1 or higher when present. To get the most recent version, drop the parameter entirely.

**Comment 3: the version and beta headers are missing.** The example calls for the Claude API, Claude Platform on AWS and Google Cloud (Anthropic managed) all send `anthropic-version: 2026-10-21` and `anthropic-beta: managed-agents-2026-04-01`. Match them.

**Comment 4: `model` is not a string.** In the example response it is an object with `id` (`"claude-opus-5-5"`), `effort` (`{"type": "low"}`), `inference_geo` and `speed` (`"standard"`). Read `.model.id` for the model name.

**Comment 5: skill versions are strings.** Each `skills` entry has `skill_id`, `type` and `version`, as in `{"skill_id": "xlsx", "type": "anthropic", "version": "1"}` or the custom skill `skill_011CZkZFNu9hAbo3jZPRgTmx` at `"2"`. Only the agent's top-level `version` is numeric, so compare skill versions against quoted values.

The revised script:

```bash
curl https://api.anthropic.com/v1/agents/$AGENT_ID \
    -H 'anthropic-version: 2026-10-21' \
    -H 'anthropic-beta: managed-agents-2026-04-01' \
    -H "Authorization: Bearer $ANTHROPIC_API_KEY" > agent.json
jq -r '.model.id' agent.json
jq '.skills[] | select(.version == "2")' agent.json
```